Railway is a cloud infrastructure product listed in the Claude Marketplace on claude.com, in the part of the marketplace that covers agents and products. Its listing carries the label "Agentic Cloud Infrastructure | Powered by Claude". According to that listing, developers use Railway to ship apps, databases and agents to production in minutes on what it calls the all-in-one intelligent cloud.